**Q: Our Windows SSH client lives in each user's local app data folder. Can Claude Desktop's `sshClientPath` point there?**

Claude Desktop v4.4212.0 (2026-10-29) allowed a Windows value starting with `%LOCALAPPDATA%\`, read as the signed-in user's own local app data folder. SSH sessions do not connect unless all of these hold:

- Machine-wide policy (HKLM) itself sets the value as a plain string (REG_SZ).
- An administrator sets `sshTransport: system-openssh`.
- Claude is not running with administrator rights.

A configuration server, if you use one, must repeat both this value and `sshTransport`, or the device's values are not used.

The risk is that users can swap out a program in that folder. A user who does so can bypass `sshClientPath` and `sshHostAllowlist`, and the program can see SSH passwords.